Switching from one Bedrock offering to the other won't give an AWS GovCloud workload a way to continue a paused Claude turn with a resumption token. That capability is the Resumable Messages beta on the Messages API, and it is unavailable in GovCloud on Amazon Bedrock as well as on Amazon Bedrock (bedrock-runtime). The exclusion covers every model that the two offerings list for the beta, including Claude Opus 5.5 and Claude Haiku 5.5.